**Adding routing or tenant headers to model requests in Claude Desktop on 3P**

A deployment of Claude Desktop on 3P (third-party mode) may need each model request to carry a routing header or a tenant header. From version 1.8089.0, an administrator can define such headers as name → value pairs in one object, and every model request then includes them. Credentials do not belong among these pairs, since the object is kept and handed out as plain configuration. The setting is called "Custom inference headers" in the app, and the managed-configuration key is `inferenceCustomHeaders`.